**Four mistaken assumptions about risk detection on self-hosted Managed Agents**

Risk detection on a self-hosted Claude Managed Agents server reviews agent sessions, emails about new high-risk ones found by the daily check, and can pause agents. These assumptions lead operators to the wrong fix.

**"I built the agent, so I can resume it."** Resuming takes an administrator whenever the pause came from risk detection or from an administrator. Everyone else has to ask one.

**"No Resume on the page must be a display glitch."** An agent page without **Resume** can mean that risk detection is off on the server. Check why the feature might be absent from the console. For example, `risk_detection.serve` may be `false` in the settings file, `.env` may set `CMA_RISK_DETECTION__SERVE` on Docker Compose, or the startup log may contain `risk_detection.serve stays off` or `the database has not applied`.

**"An `http` address is fine for an internal console."** The `console.url` setting, which gives emails their link to the console, needs the `https` scheme. With `http://console.example.com`, the server log shows `console.url is not an https URL`. Write `https://console.example.com`.

**"A leftover password variable is harmless."** Suppose you remove `mail.username` but leave `CMA_MAIL__PASSWORD`, the environment variable for the mail password. The log then shows `the CMA_MAIL__PASSWORD environment variable is set and mail.username is not`. Either set `mail.username` again or remove the variable.

The last two are settings errors, and the server needs a restart after you fix either one.